The preferred browser is the one Claude opens first, and each user picks it individually when a Team or Enterprise organization has turned on both the built-in browser of Claude Desktop and the Claude in Chrome extension. The starting choice depends on the person. Existing Claude in Chrome users keep the extension as their default, while all other users begin with the built-in browser.